`skills/oauth/references/granular-scopes.md` is a reference file in the partner-built Zoom plugin, a Claude plugin kept in the GitHub repository anthropics/knowledge-work-plugins. Its tables pair Zoom Meeting API endpoints with the granular OAuth scopes listed for each one. The scope names follow the pattern `product:action:resource`, and variants add a final `:admin` or `:master` segment. The scope for getting a meeting or webinar summary appears in all three forms:

```
meeting:read:summary
meeting:read:summary:admin
meeting:read:summary:master
```